**Q: How should numbers, money and dates look in documents made with the applying-brand-guidelines skill from claude-cookbooks?**

The data presentation rules of that example skill tell Claude to use comma separators for thousands, the $X,XXX.XX format for currency, one decimal place for percentages (XX.X%) and Month DD, YYYY for dates. Under those patterns an amount appears as $4,250.00 and a rate as 12.5%. In tables, numbers are right-aligned and text is left-aligned. Table headers use the brand blue and rows alternate in color. The rules sit in the skill's SKILL.md in the anthropics/claude-cookbooks repository, written for the made-up sample brand Acme Corporation.